At an online course company, a grading helper runs students' coding submissions and writes feedback. The developer rebuilds the same bundle for every submission: the model choice, the grading instructions and the list of tools. Copies of that bundle have drifted apart across three scripts.

Claude Managed Agents, in beta, has a place for this bundle. An agent is the definition of the model, system prompt, tools, MCP servers and skills. It is created once and then referenced by its ID across sessions, where a session is a running instance of the agent performing a specific task.

For the grading helper, the developer creates one agent with the grading instructions as its system prompt, saves the agent's ID, and starts a session for each submission that refers to that ID. All three scripts then point at the same definition.